**Showing which model, version and session are running**

To print the active model in the Claude Code status line (the customizable bar that displays a script's output), parse the JSON arriving on stdin. The display name, such as "Opus", is in `model.display_name`, and the identifier, such as `claude-opus-5-5`, is in `model.id`. A unique ID for telling sessions apart comes from `session_id`. The location of the conversation transcript is `transcript_path`, the running Claude Code release is `version`, and the output style in use is `output_style.name`.

```json
{
  "model": { "id": "claude-opus-5-5", "display_name": "Opus" },
  "output_style": { "name": "default" }
}
```